**Where did "New York" come from?**

*Testing a weather tool on the Claude API. I typed "What's the weather?" with no city, and the call came back for New York. Huh?*

Claude guessed. Your `get_weather` tool requires a `location`, the prompt didn't supply one, and Claude, particularly Claude Sonnet, might fill such a gap with values that the user never gave. The resulting `tool_use` block can look like this:

```json
{
  "type": "tool_use",
  "id": "toolu_01A09q90qw90lq917835lq9",
  "name": "get_weather",
  "input": { "location": "New York, NY", "unit": "fahrenheit" }
}
```

Both the city and the unit are guesses here. Claude Opus is much more likely to recognize the missing parameter and ask for it, although how Claude handles missing parameters is not guaranteed, especially with more ambiguous prompts and less capable models.